Two worries hold up a release of a music-production assistant on Claude Fable 5.1. Its tools come from a hash map, so their order shifts between requests, and it carries rarely used mastering tools that the team would like kept out of the way.

The Claude API's preserved-thinking prefix check, which confirms the conversation before a replayed `thinking` block is unchanged, compares tools by name, description and `input_schema`. Order is not a problem: reordering tools doesn't break the check. A tool marked `defer_loading: true` also sits outside the comparison until something references it:

```json
{
  "name": "master_track",
  "description": "Apply mastering to a mix",
  "input_schema": {"type": "object"},
  "defer_loading": true
}
```

The exemption ends once the tool is referenced. Adding or removing a plain tool, or editing a compared tool's text, still invalidates earlier thinking.